**Compaction and context editing: where each one runs**

Compaction is a server-side feature of Claude Platform: when a conversation approaches the context window limit, it automatically summarizes the whole conversation. Context editing is narrower in scope and clears specific tool results on the client. Either feature can be paired with the memory tool, through which Claude keeps files under `/memories` that persist across conversations. They differ in location (server versus client) and in action (summarizing everything versus removing selected tool results).